**I'm new to administering our org on the Claude API. If I flip the compliance setting to "enabled", what actually starts happening?**

Two things begin. Sending `state` as `enabled` to `POST /v1/organizations/compliance_settings` turns on the Compliance API for your organization, and it also starts the capture of organization activity events. You don't make a separate call to start that capture, because the one setting controls both. The request body looks like this:

```json
{
  "state": {
    "type": "enabled"
  }
}
```

A 200 response confirms the change by returning the settings with `state` set to `{"type": "enabled"}`.